# Design note: compaction for an agent on Claude Models on Google Cloud (Anthropic managed)

**Context.** A team is building a long-running research agent on Claude Models on Google Cloud (Anthropic managed). Its sessions involve much follow-up work and may outgrow the context window, so the design relies on compaction, which replaces older conversation content with a summary.

**Status.** Threshold compaction is a beta feature available on select models. It is eligible for zero data retention, subject to restrictions on Covered Models. On this platform the beta covers both the Messages API and Managed Agents.

**Choosing the API.** With Managed Agents, the team writes no compaction configuration. The feature runs at all times, shrinks the session's conversation history to fit the context window, and emits `agent.thread_context_compacted` once per compaction. With the Messages API, the team would have to enable it on its requests.

**Choosing the model.** Both APIs on this platform list the following:

- Claude Opus 5.6, 5.5, 5, 4.8, 4.7 and 4.6
- Claude Sonnet 5.6, 5.5, 5 and 4.6
- Claude Fable 5.2, 5.1 and 5
- Claude Mythos 5.2, 5.1 and 5
- Claude Haiku 5.5

Managed Agents adds one more, Claude Haiku 4.5.

**Portability check.** The team prototyped on the Claude API using the Messages API. That list has the same Fable (5.2, 5.1, 5), Opus (5.6 through 4.6 as above), Sonnet (5.6, 5.5, 5, 4.6), Mythos (5.2, 5.1, 5) and Haiku 5.5 entries, and it also includes Claude Mythos Preview. Mythos Preview is not listed on Google Cloud (Anthropic managed), so a prototype built on it needs a different model there.

**Decision.** The team uses Managed Agents with Claude Sonnet 5.6 and records each `agent.thread_context_compacted` event.